`list_cost` is the field in a Claude Managed Agents (beta) session's `usage` that prices everything the session has consumed so far at public list rates. It has two parts: `amount`, a whole number of cents held in a string, and `currency`, a currency code. The value below therefore means $1.87, not $187.

```json
{
  "list_cost": {
    "amount": "187",
    "currency": "USD"
  }
}
```